Two small jobs are planned at a ferry operator: a weekly report of the outside-service keys that Claude can use from Slack, and a separate task that replaces those keys. The developer wonders whether both jobs need the same permissions.

They don't. Those keys are Claude Tag Bundle credentials, which a Bundle holds so that Claude can call outside services from Slack, and the Claude Tag API manages them. Calls authenticate with an Enterprise Admin API key supplied in `ANTHROPIC_API_KEY`. The report only reads, so its key needs the `read:claude_tag` scope. The replacement task changes credentials, so its key needs `write:claude_tag`, plus `read:claude_tag` if it inspects a credential before rotating it.

The Claude Tag API is in beta, under the beta header `experimental-claude-tag-2026-10-21`, and it's limited to Claude Enterprise organizations. The ferry operator has to be one for either job to run.